**Prompt says "intake". Which file is that in Clinical Trial Forecast?**

It is `intake/notes/background.md`, and it applies when the person running the forecast supplied background. Clinical Trial Forecast is the skill in the anthropics/life-sciences repository that estimates the probability that a registered clinical trial meets its goal. Its prompts sometimes describe a file layout that differs from the one a run uses, and the word "intake" is one such case. When a prompt mentions the intake and background was provided, a helper should open `intake/notes/background.md`, a path relative to the project folder.